The checklists for `incident-investigate`, a skill in Anthropic's claude-tag-oncall plugin, include the severity question "Is data, money, or safety at risk?" According to them, an incident ranks high if data is being lost, corrupted or exposed, if payments are taken or missed wrongly, or if it has a safety or legal edge. That high ranking holds even when few users notice the problem.